`chatService`, `zvaService`, `videoService` and `scheduledCallbackService` are the four services of the Zoom Contact Center SDK for iOS as listed by the `contact-center/ios` skill, which is part of the partner-built Zoom plugin in the `anthropics/knowledge-work-plugins` repository. They appear in the skill's SDK surface summary, after the manager, context and item entries. Their names line up with the chat, ZVA, video and scheduled callback integrations that the skill says it covers.